Two engineers at a warehouse-labeling startup disagree about which secret their "stop billing this customer" job needs. One has the app's client assertion, and the other has a service account token.

Both can work, because Linked billing in Claude Platform OAuth (beta, so endpoints and behavior can change) has two unlink routes with different credentials:

| Route | Authenticates with | Beta header |
| --- | --- | --- |
| `POST /v1/user_profiles/{id}/unlink` on the Claude API | Your app's operator service account | `user-profiles-search-2026-08-30` |
| Revocation request to `auth.claude.com` | Your app's client authentication | None |

The engineer with the operator service account's access token calls the unlink endpoint and must send `anthropic-beta: user-profiles-search-2026-08-30`. The engineer with the client assertion, a JWT used for client authentication, sends the revocation request and adds no beta header.